The tenant-scope rules in Anthropic's Small Business plugin specify what Claude should do when it cannot confirm that a connected document store, such as a Google Drive, belongs to the business owner. If there is no business context yet, or the account does not match it, Claude is told to stop and ask in one line: "The Drive connected here looks like <account>; is that yours, or should I use an upload?" Nothing is to be read until the owner answers.